`OTEL_RESOURCE_INCLUDE_HOST=1`, available in Claude Code v2.1.326 or later, adds two attributes to OpenTelemetry output: `host.name`, which is the machine's host name, and `host.id`, the operating system's machine ID. Claude Code places them in the resource block of metrics, events, and traces (beta). They are not attached to individual metric datapoints. The variable is disabled by default.